**One preference for every Cowork session**

A preference that should hold no matter which Claude Cowork session you start, such as a convention for how documents are laid out, belongs in your account settings. Open claude.ai/settings/cowork, the **Settings > Cowork** page. There you click **Edit**, type the text, and finish with **Save**. The item that the **Edit** button sits beside, and the name of this account-wide setting, is **Global instructions**.